The `read:compliance_activities` scope belongs on the key that is created to audit Claude Desktop administrator changes with the Compliance API's Activity Feed. The Primary Owner does the setup in three steps:

1. Switch to the deployment's organization and go to **Organization settings > API** (https://claude.ai/admin-settings/api-access).
2. Turn on the **Compliance API** switch.
3. Create a key with the `read:compliance_activities` scope.

Step 2 starts recording in every organization under the same parent organization, so check what the Compliance API captures in the other organizations beforehand.